**Don't deny on surprise: forward compatibility in Inference hooks transcripts**

A fallback branch that refuses anything unexpected is the wrong design for parsing conversation content in Inference hooks, a feature limited to Claude Enterprise. Anthropic can add block kinds, and turning a request away merely because it contains one is not permitted. The server that issues verdicts is free to read any extra fields it finds on the block, without counting on them to exist. Only one field is assured on a block of an unrecognized kind, and that field is `type`.